**How to run /financial-statements in Anthropic's finance plugin**

These steps apply to the financial-statements skill in the finance plugin of Anthropic's knowledge-work-plugins repository.

**1. Type the command.** It takes two arguments:

```
/financial-statements <period-type> <period>
```

**2. Pick the period type.** This sets the span of the P&L (profit and loss statement) and what it is measured against. `monthly` covers one month against the prior month and the same month a year earlier. `quarterly` covers one quarter against the prior quarter and the prior-year quarter. `annual` covers a full year against the prior year, and `ytd` covers the year to date against the prior year's YTD figures.

**3. Name the period.** Write it in a form such as `2024-12`, `2024-Q4` or `2024`. For a December close, the full command is:

```
/financial-statements monthly 2024-12
```

**4. Supply the data.** The skill refers to connected tools through the placeholders `~~erp` (an enterprise resource planning system) and `~~data warehouse`. With either one connected, Claude is instructed to pull trial balance or income statement data for the chosen period, comparison data (prior period, prior year, budget/forecast), and the account hierarchy and groupings used for presentation.

Without a connection, the instructions have Claude suggest connecting one of those tools, or else pasting trial balance data, uploading a spreadsheet or providing income statement data. Be ready to hand over current-period revenue and expenses by account or category, comparison figures (prior period, prior year and/or budget), and any known adjustments or reclassifications.

The command does not provide financial advice, so have a qualified financial professional review the result before it goes into reporting or filings.